Enterprise Frontier Safeguards (EFS) on Claude Platform carries a firm limit on data: a workspace with EFS turned on must never receive protected health information. A platform that offers EFS to its customers has to keep this category of data out of every request it routes to such a workspace. The rule is stated without exceptions.